A brief is the self-contained task that a lead agent hands a specialist in a Claude Managed Agents (beta) multiagent session, and its contents depend on who receives it. In an engineering team, the concurrency reviewer's brief carries the changed file paths and the invariants that must hold. The test writer's carries the module path, the behavior to pin down and the test command. Subagents see none of the lead's conversation, so the brief has to include these inputs.